The `sandbox.excludedCommands` setting, placed in `~/.claude/settings.json`, lets Claude Code run a program that fails inside the Bash sandbox. Add a pattern for the program's command:

```json
{
  "sandbox": {
    "excludedCommands": ["docker compose *"]
  }
}
```

An excluded command runs with no sandbox limits on writes or network connections. It goes through your permission rules and permission mode, which means it can skip the approval prompt. Before using the setting, try allowing the folders and hosts the program needs, and keep each pattern as narrow as the program allows.